**Off-limits data in a Claude workspace with Enterprise Frontier Safeguards**

**Q:** Once Anthropic approves a customer for Enterprise Frontier Safeguards (EFS), I assume they can push any kind of data through our EFS workspace. Is anything actually excluded?

**A:** Yes. Protected health information must never be sent to a Claude Platform workspace that has EFS turned on. The rule is a flat "never" attached to the workspace, so an approved user profile doesn't lift it. Approval settles whether Anthropic accepts the customer for EFS, and it doesn't make protected health information acceptable in that workspace. Keep the rule in mind whenever you decide which requests go through the workspace with EFS on, for test requests and real ones alike.